**The life of a customer-owned bucket under EFS**

A bucket used for Enterprise Frontier Safeguards (EFS) passes through four stages, and each has its own rule. EFS, which is in beta, is Zero Data Retention for eligible organizations: Anthropic doesn't retain prompts and responses, and Sealed Safety Data (prompts, responses and model reasoning, encrypted in Anthropic's format) is written to storage that the customer owns.

*Creation.* The provider comes first. On Claude Platform, meaning the Claude API set up in the Claude Console, the bucket can be in Amazon S3 or in Google Cloud Storage. The other two platforms leave no choice: Claude Platform on AWS supports Amazon S3, and Claude Models on Google Cloud (Anthropic managed) supports Google Cloud Storage.

*First use.* Using a bucket ties it to one Anthropic organization. A second organization can't be pointed at it and needs a bucket of its own.

*Service.* While data accumulates, the owner leaves the contents as they are and adds nothing. A single kind of write is permitted: when the bucket receives Safety Cases, which people at the customer's organization review, the team may write its response files there.

*Retirement.* EFS can't run without customer-owned storage, so a workspace that stops using its bucket has left EFS. After that step, the owner deletes the bucket's storage destination if that is possible. When it isn't possible, the owner talks to the Anthropic account team before removing Anthropic's access to the bucket. The age of the data doesn't lift this requirement, which holds even when every object in the bucket is past the retention period.